Paying a due bill happens on recip.to, outside Claude, for users who check their Indian electricity, water, piped gas, mobile postpaid or broadband bills in chat. The route there is a link placed at the end of the reply whenever a bill is due, and it opens that bill on recip.to. This is the arrangement in MyBills AI, whose Claude marketplace listing states, "Nothing is paid inside Claude."